A reporting specialist's trend line plunges on one date, and a regional vice president asks what went wrong on the floor. Nothing is known to have gone wrong; an export was missing, and the specialist's chart drew the day as a low point.

The pulse day record contract in the claude-for-manufacturing plugin forbids that drawing. The record is the per-site daily history behind the Operations Command Center dashboard's trend, and its `data_complete` flag is false when the planning, production output or downtime export fails to cover the whole production day. The contract says a day with `data_complete: false` is a gap in the trend, never a zero.

Plotting such a day as low turns "we could not see it" into "it was bad," the failure that the plugin's `absent-is-not-zero.md` exists to stop. The fix is to check the flag and leave a gap on that date.